An engineering lead at a health software company needs to pull structured information out of patients' medical records and wants to adopt newer AI models quickly as they come out. He looks for a team that has done this through a cloud provider. Carta Healthcare is one. On Anthropic's healthcare solutions page, Andrew Crowder, its VP of Engineering, said: "Carta Healthcare's implementation of Anthropic models via Amazon Bedrock has allowed for rapid and secure deployment of the newest models." He added that this unlocked Carta's "hybrid intelligence AI system," which he said "is turning into a complete re-invention of understanding a patient's medical record for clinical data abstraction." Clinical data abstraction is the job the engineering lead has in mind, and Carta's route to Anthropic's models, by Crowder's account, ran through Amazon Bedrock.